The team behind a bookkeeping app wants an activity feed that marks each agent action as permitted, waiting or refused. Their first version guesses the status by matching text in later tool results.

Claude Managed Agents reports the status on the tool-use event itself. Events of type `agent.tool_use` (prebuilt tools), `agent.mcp_tool_use` (tools from connected MCP servers) and `agent.custom_tool_use` (tools your application runs) carry `evaluated_permission`, the outcome of the permission check. Its value is `"allow"`, `"ask"` or `"deny"`, and those three values map onto the feed's three labels.

The field appears under any permission policy, so the feed can read it whether a tool is set to `always_allow`, `always_ask` or `auto`. One exception needs handling: `evaluated_permission` is absent on some `agent.custom_tool_use` events, so the feed's code should check that the field exists before reading it on those events.